Years of family-tree findings live in the notes of a genealogy research agent, and its users would be upset to lose a single great-grandparent. The developer has postponed any automated tidy-up for fear of an irreversible rewrite.

With Dreams in Claude Managed Agents (research preview, Claude API), the original notes stay as they are. A dream reads a memory store, the agent's collection of saved notes, along with past session transcripts, but it never modifies that input store. Everything it produces goes into a separate output memory store with its own ID, reported in the dream's `outputs` array.

The developer can therefore run a dream on the genealogy store, read through the output store, and decide afterward. If two distinct relatives were merged or the new structure is simply worse, the output is discarded and the input store remains unchanged.